# AI Fluency and the Builder's Role

Claude Academy's course "AI Fluency for builders" is written for product people, designers and makers, whom it groups under one name: builders. A builder is defined by scope of ownership. Builders own the full arc of the work, which starts with a customer problem and ends with a shipped solution.

## What fluency means

AI Fluency, in the course's definition, is working with AI in four ways:

- effectively
- efficiently
- ethically
- safely

Efficiency is one quality among four in this definition, and ethics and safety belong to it as much as effectiveness does.

## The 4D Framework

Every lesson in the course is anchored by the 4D Framework, a set of four competencies: Delegation, Description, Discernment and Diligence. The course presents them as interconnected. The opening lesson previews the framework, and the lesson after it introduces the four competencies, which shape each AI collaboration in the course.

## The opening lesson

"Welcome to AI Fluency for builders" is lesson 1. It runs 15 minutes and contains a 4-minute introductory video that explains what AI Fluency means in practice. A learner who completes the lesson should be able to do three things:

1. Give a definition of AI Fluency and explain how it applies to their own role as a builder.
2. Build a reusable brief that supplies AI with their values, constraints and context.
3. Decide if, when and where to delegate to AI in the builder process.

The third goal includes the word "if", so whether to delegate at all is part of the decision, along with its timing and its place in the process.